Past-turn thinking blocks, which contain Claude's reasoning from earlier in a Claude API conversation, are best sent along on a later user turn. The API decides per model whether to keep or strip them, and only kept blocks are billed. Omitting them is permitted when no tool loop is underway, with one limit: a block positioned between two blocks that are being kept can't be left out.